An on-call engineer named Sofia keeps getting tickets saying the data-cleanup agent "hangs sometimes." Her team's workaround has been print statements scattered around the code, which still do not show which tool ran, how long it took, or where the session got stuck.

The Claude Agent SDK answers those questions through OpenTelemetry. Sofia sets the OpenTelemetry environment variables at the container or orchestrator level, and from then on the application's `query()` calls export spans, metrics and log events to the team's collector, the service that receives telemetry. `CLAUDE_CODE_ENABLE_TELEMETRY=1` is among the variables, with `OTEL_EXPORTER_OTLP_ENDPOINT` giving the collector's address.

One limit matters when she starts debugging: prompt text and tool inputs are left out of the exports by default. She can see tool activity and timing, but including the prompts or the inputs passed to tools requires turning on separate opt-in flags.